A code-migration agent at a software consultancy fails on its biggest rewrites. The developer sees the same model call repeated in the relay's log, several minutes apart, before the turn finally fails. He wonders why the call repeats and whether the repeats cost money.

His server runs self-hosted Claude Managed Agents with streaming on, and the relay is its model gateway. The gateway buffers replies, meaning that it holds them back. When buffering keeps a streamed reply waiting past `limits.stream_idle_timeout`, which defaults to 5 minutes, the server tries again and keeps retrying until the turn fails. Every one of those attempts might be billed.

To stop the pattern, he turns off buffering in the model gateway. If the gateway doesn't allow that, he turns off streaming, which is possible only with the `gateway` provider and its `inference.gateway.streaming` setting.